**Recurring patterns in the Go client for Message Batches**

Code that uses the Message Batches API (asynchronous processing of Claude Messages API requests) through the Claude Go SDK follows a few shapes that repeat from method to method.

**Loop first, check the error afterward.** To enumerate batches, call `ListAutoPaging` on `client.Messages.Batches`. What comes back is an iterator that handles paging for you. The loop condition is `Next()`, the item is `Current()`, and any failure is read from `Err()` once iteration stops:

```go
var ids []string
iter := client.Messages.Batches.ListAutoPaging(ctx, anthropic.MessageBatchListParams{Limit: anthropic.Int(20)})
for iter.Next() {
    ids = append(ids, iter.Current().ID)
}
if err := iter.Err(); err != nil {
    log.Fatal(err)
}
```

The stream from `ResultsStreaming` is read with the same `Next`, `Current` and `Err` trio. Omitting the final check leaves a failed listing unreported.

**A helper around the list limit.** `Limit` in `MessageBatchListParams` is written as `anthropic.Int(20)`.

**A params struct on each call.** Methods that act on one batch take a params struct after the ID, filled or not: `MessageBatchGetParams{}` for `Get`, `MessageBatchResultsParams{}` for `ResultsStreaming`, and `MessageBatchCancelParams{}` for `Cancel`.

**A `Beta` prefix for beta work.** When a batch needs a beta feature, it goes through `client.Beta.Messages.Batches` and the type names gain a prefix. Creation uses `BetaMessageBatchNewParams`, `BetaMessageBatchNewParamsRequest` and `BetaMessageBatchNewParamsRequestParams`. Polling uses `BetaMessageBatchGetParams`, reading results uses `BetaMessageBatchResultsParams`, and a successful request shows up as `BetaMessageBatchSucceededResult`.